`You've hit your channel's monthly spend limit` in Claude Code refers to the budget of the single Slack channel that the session runs in. Your organization may still have budget outside that channel. An org owner or the channel's manager can raise the limit on claude.ai, as the full message says:

```text
You've hit your channel's monthly spend limit · an org owner or channel manager can raise it in the channel's Claude settings
```